A bug report lands on Rashid's desk: the play button in his video app overlaps the captions when the folding phone is bent to about 110 degrees. Dragging a slider to hit that angle after every rebuild sounds tedious.

Claude can do the folding for him. In the iOS Simulator pane of Claude Code Desktop, which is in public beta on macOS, Claude folds an iPhone Duo simulator on request. It accepts any of the three poses (closed, half open, or open), or a half-open hinge angle from 1 to 179 degrees. Rashid can write:

```text
Run the app on the iPhone Duo simulator, fold it half open to 110 degrees, and check the player screen.
```

This needs Claude Desktop v4.29.0 or later, plus Xcode 27.1 or later with its iOS simulator runtime.